On his first morning as a data engineer, Tomás finds an invitation to his employer's Claude Console organization. His manager said the team uses Claude Code and bills it through the Console, but nobody told him what remains on his side.

An admin's invitation does not finish the setup. Each user invited to a Claude Console organization for Claude Code needs to complete four steps:

1. Accept the Console invite.
2. Check the Claude Code system requirements.
3. Install Claude Code.
4. Log in with Console account credentials.

After installing, Tomás runs `claude` in his terminal, and a browser window normally opens for login on first launch. If the browser doesn't open, he presses `c` to copy the login URL and pastes it into his browser. He uses his Console credentials for this login, and the terminal shows `Login successful` when it completes.